**From 150K tokens to 15K in a claims agent**

Savings of 12% and 16% were reported on August 9, 2026, in the Claude Cookbook's cost optimization guide, measured against an unmanaged run that cost $1.7945. The workload was one conversation adjudicating three claims, with a roughly 135K-token ledger sitting in context. Both managed runs shrank the window from around 150K tokens to around 15K. The 12% result ($1.5722) came from tool use clearing triggered at 150K input tokens; the 16% result ($1.5114) came from server-side compaction at the default 150K trigger. Both are Claude API beta features.